Omar, a backend developer at an education company, gets a status he has not seen before while working with an outside key through the Claude API. His earlier errors were all 400s, but this one is HTTP status 409:

```
error_code: "external_key_changed"
```

The Claude API External Keys error `external_key_changed` means that the external key changed while the request was validating it. The remedy is to send the request again. It is the only one of the four External Keys error codes with status 409; `external_key_in_workspace_policy`, `external_key_validation_failed` and `external_key_validation_timed_out` all return 400. Omar makes his code resend the request when `external_key_changed` appears.